Every quarter, a coworking-space operator swaps out the secrets on its servers. Next on the list is the one used by the VM that exposes the room-booking server to Claude, which was installed with federated identity rather than by hand.

On MCP tunnels for Claude Platform (research preview) with programmatic access, rotation means re-running the setup component, the `setup` service in the Docker Compose file. First edit `docker-compose.yaml` and raise the integer in `--token-version`, because setup refuses to rotate on an unchanged value. Then, from `mcp-tunnel/`, set the Workload Identity Federation identifiers, supply a freshly minted OIDC JWT, and hand the new token to the cloudflared container:

```bash
export ANTHROPIC_FEDERATION_RULE_ID=fdrl_...
export ANTHROPIC_ORGANIZATION_ID=00000000-0000-0000-0000-000000000000
export ANTHROPIC_IDENTITY_TOKEN=...

docker compose run --rm setup

export TUNNEL_TOKEN=$(sudo cat data/tunnel-token)
docker compose up -d cloudflared
```

Also export `TUNNEL_ID` if it was set during install, and `ANTHROPIC_WORKSPACE_ID` if the rule is workspace-scoped.